**What do I type into Claude Code to get my project moved to the newest Opus?**

Enter this in Claude Code, and it migrates your code to a newer model:

```text
/claude-api migrate this project to the latest Claude Opus model
```

The line begins with `/claude-api`, and the rest is the request in plain English. If the project calls Claude Models on Google Cloud (Google managed), review two things afterward. Regional endpoints serve only Claude Sonnet 4.6 and earlier models, so a newer model needs a global or multi-region endpoint. Claude Opus 5.6 (`claude-opus-5-6`) also returns a 403 error unless the Google Cloud project has data sharing turned on or zero data retention approved for that model.